**Q: I keep my books in QuickBooks Online. Is there something that lets Claude actually edit them, instead of me copying numbers back and forth?**

Yes. Meridian Connector for QuickBooks, a plugin listed on the Claude marketplace, is built for that job. Its listing describes the purpose in one line: "Make changes to QuickBooks Online from within Claude." According to the same listing, the connector lets Claude securely read from and write to QuickBooks Online, so it works in both directions: Claude can pull information out of a company's books and can also put new information in. On the writing side, the listed uses include creating transactions and attaching receipts to them.